**OAuth sign-ins as Claude Tag bundle credentials**

An OAuth sign-in can serve as a credential in a Claude Tag bundle, the set of credentials saved under Organization settings > Claude Tag. When your organization has signed in to a service this way, the self-hosted Agent Proxy, which runs in your network and can add credentials to Claude Code sessions' requests, gets that service's access token.